**How do I point the Anthropic Java client at Amazon Bedrock?**

*The 2.x versions of `anthropic-java` and `anthropic-java-bedrock` are in my build. What does a minimal request to Claude Opus 4.6 on `bedrock-runtime` look like?*

Build the client with `AnthropicOkHttpClient.builder()` and pass `BedrockBackend.fromEnv()` to `.backend(...)`. The `BedrockBackend` class lives in `com.anthropic.bedrock.backends`. Send the request with `client.messages().create(params)`, and give it a Bedrock model ID such as `global.anthropic.claude-opus-4-6-v1`. This program asks a question and prints the text blocks of the reply:

```java
import com.anthropic.client.AnthropicClient;
import com.anthropic.client.okhttp.AnthropicOkHttpClient;
import com.anthropic.bedrock.backends.BedrockBackend;
import com.anthropic.models.messages.MessageCreateParams;
import com.anthropic.models.messages.Message;

void main() {
    AnthropicClient client = AnthropicOkHttpClient.builder()
        .backend(BedrockBackend.fromEnv())
        .build();

    MessageCreateParams params = MessageCreateParams.builder()
        .model("global.anthropic.claude-opus-4-6-v1")
        .maxTokens(1024L)
        .addUserMessage("What is the capital of France?")
        .build();

    Message response = client.messages().create(params);
    response.content().stream()
        .flatMap(block -> block.text().stream())
        .forEach(textBlock -> IO.println(textBlock.text()));
}
```